Letting every employee build their own Claude Code workflows with no telemetry in place "would be very dangerous," in the words of one platform engineering manager interviewed by Anthropic for an August 2026 article on auto mode. His company has much more confidence, he said, for two reasons: it has telemetry, and the workflows it has built out are relatively standard. The speaker was Evan Magnussen of Garner Health, the healthcare technology company.